The engineer behind a solar installation quoting tool wants an agent that can hand roof measurements to a helper and crunch big batches of site surveys, and wonders whether a consulting model comes along too. In Claude Managed Agents (beta, header `managed-agents-2026-04-01`), setting `multiagent.type` to `"multiagent_20261001"` provides three settings, each switched on or off separately:

- `workflows` enables dynamic workflows, programs the agent writes to run many agents. It starts enabled.
- `subagents` enables delegating to agents that the developer lists and to agents that the agent defines itself. It also starts enabled.
- `advisor` enables an advisor model that the agent consults for guidance. It starts disabled.

The quoting agent therefore gets batches and helpers from the type alone, while an advisor needs an explicit setting with a `model`. Amazon Bedrock offers neither this type nor advisor models; there the block takes only `coordinator`.